Outside counsel takes over when the response to an incoming cease-and-desist letter is to pre-empt the sender or to file to cancel. Claude is instructed to escalate rather than draft in those two cases, and the escalation follows the IP litigation row in the user's practice profile, the setup file that records enforcement posture and approval matrix. This rule sits in the hand-off step of receive mode in `/ip-legal:cease-desist`, a skill of the ip-legal plugin in Anthropic's claude-for-legal repository.